**Questions and Answers: What Stays in the Conversation History**

These answers concern the agent loop of computer-use-best-practices, a reference implementation in Anthropic's claude-quickstarts repository.

**Does dropping an old screenshot always save money?**
No. The README argues that an already-cached screenshot costs almost nothing to carry, whereas removing it forces a re-cache of everything that followed it. The saving covers that invalidation only once the image would have been read on the order of ten more times. Pruning is worth it only if it prevents a summarization, the server-side step that condenses the conversation, so short, screenshot-light tasks that never near the trigger are cheapest unpruned.

**Why avoid a summarization?**
It is the costlier event: a full extra API turn that takes in the whole conversation, writes a multi-paragraph summary, and leaves the next turn with a cold cache. An interval-prune rollover, the periodic drop of old images, re-processes only the changed suffix and generates no output tokens.

**What does pruning never remove?**
User and assistant messages stay, and they can accumulate. Pruning is therefore much faster and cheaper in the short run but may prove more expensive over many future turns.

**How do advisor results enter the history?**
The experimental advisor tool runs wholly on Anthropic's side, has no client-side `execute()`, and is the only tool not defined in `computer_use/tools/`. The loop lists it in the `tools` array, adds timing and weighing guidance to the system prompt, displays advice in dim text, and round-trips the result blocks on later turns. A short reminder joins a tool result every `cfg.advisor_reminder_interval` turns without a call.

**When are advisor results removed?**
After `advisor_max_conversation_uses`, the loop drops the advisor and strips its result blocks, since the API rejects orphaned results. Other advisor fields include `advisor_model`, `advisor_caching` and the per-request cap `advisor_max_uses`.